A product catalog with descriptions, photos and demo clips contains more than text, so its search index needs an embedding model that accepts all three media. Voyage AI's model for text, images, and video is `voyage-multimodal-3.5`. A library of long manuals raises another requirement, namely retrieving at the level of chunks (pieces of a document) and at the level of whole documents. For that, the Voyage AI model to use is `voyage-context-4`.